# Terraform resource or direct Admin API call? Sorting an administration backlog

An administrator has five tickets and wants to know which ones the Anthropic Terraform provider can close. The provider's organization resources call the Admin API, but they cover only workspaces, workspace members, service accounts, federation rules, encryption keys and OpenTelemetry destinations.

| Ticket | Route |
| --- | --- |
| Invite a new hire | Call the Admin API directly. |
| Pull a usage report or manage Developer API keys | Call the Admin API directly. |
| Retire an OpenTelemetry destination | Destroy `anthropic_telemetry_destination`, which deletes it. |
| Take a service account out of a workspace | Destroy `anthropic_workspace_service_account`. |
| Configure Claude Tag in Slack | Use the `anthropic_beta_claude_tag_*` resources. |

Two rows carry conditions. The service account is removed from ordinary workspaces, but in the organization's default workspace the destroy only puts its role back to `workspace_user`.

The Claude Tag resources serve a Claude Enterprise organization and authenticate with an Enterprise Admin API key, not with the credentials used for the other resources. They need a configuration or provider block of their own, pinned to that Enterprise organization. Where blocks share a configuration, each of the others should set `profile`; without it they can end up using the Enterprise Admin API key found in `ANTHROPIC_API_KEY`.

When a ticket matches nothing above, check the Terraform Registry at `registry.terraform.io/providers/anthropics/anthropic` before ruling Terraform out. It lists every resource type, more than the Claude Platform docs describe, with each one's arguments and attributes. Expect some resources to have deletion protection, on by default, which turns `terraform destroy` into an error for as long as it stays on.